A physiotherapy clinic's receptionist, Hana, would like a little heart that throbs in Slack to thank colleagues who cover her shifts. Anthropic's slack-gif-creator skill, which gives Claude knowledge and utilities for Slack GIFs, describes this as the pulse or heartbeat animation.

A pulse works by scaling the object's size rhythmically. The skill keeps the scale between 0.8 and 1.2 of the base size and drives it with this expression for a smooth pulse:

```python
math.sin(t * frequency * 2 * math.pi)
```

Here `t` is the animation's progress, which the skill computes from 0.0 to 1.0 as `t = i / (num_frames - 1)`.

That expression gives a smooth swell and shrink. A heartbeat has a different rhythm, so for Hana's heart the skill says to adjust the sine wave into two quick pulses followed by a pause.